**Signing credentials in a Zoom Meeting SDK app**

Anthropic's knowledge-work-plugins GitHub repository keeps a Zoom plugin in its partner-built folder. It is a Claude plugin for planning, building and debugging Zoom integrations. One of its skills, meeting-sdk, carries an environment-variables reference that names six standard `.env` keys for Meeting SDK apps: `ZOOM_SDK_KEY`, `ZOOM_SDK_SECRET`, `ZOOM_MEETING_NUMBER`, `ZOOM_MEETING_PASSWORD`, `ZOOM_ROLE` and `ZOOM_ZAK`.

Only the first two are marked as required without qualification. `ZOOM_SDK_KEY` is the Meeting SDK signature issuer identity, and `ZOOM_SDK_SECRET` is the secret used for signature generation. A developer finds the pair in the same place: Zoom Marketplace -> Meeting SDK app -> App Credentials.

The generated signature itself has a name, `MEETING_SDK_JWT`, but it is not among the six standard keys. The reference places it in a separate category, runtime-only values, and gives a two-part instruction for it: "Generate server-side and keep short-lived."

A related warning covers the secret: "Never expose `ZOOM_SDK_SECRET` in frontend/mobile clients." The two instructions fit together. Generating a signature uses the secret, the secret is barred from frontend and mobile clients, and the signature is therefore produced on the server. Three names are thus involved in signing: a key that identifies the issuer, a secret that generates the signature, and the short-lived signature that results.